**Q: Setting up our key on Claude Enterprise and hunting for the Verify button I used in the Claude Console. Was it removed?**

That button belongs to the Claude Platform flow. There, you check a customer-managed encryption key (CMEK) by clicking **Verify** beside it in the **Encryption keys** list, and the result is **Connected** or **Connection failed**.

Claude Enterprise checks the AWS KMS key after you click **Add**. Allow up to 30 seconds. Success shows **Encryption key configured.**, and you click **Done**. Failure shows **The encryption key couldn't be added.**, in which case you find the cause and retry. A key that is successfully added on Claude Enterprise can't be removed or replaced.